The Claude Science agent can dispatch jobs from inside a session to three kinds of target: an SSH host, a SLURM cluster, or a serverless GPU account that the user supplies. For SLURM, the batch directives are written automatically. Dispatch targets are gated by the same human-approval broker that gates the agent's other actions, such as code execution, so Research IT can restrict which hosts a group's install is permitted to reach.